Anthropic's Prompt Engineering Interactive Tutorial is no longer maintained, and its README in the GitHub repository anthropics/prompt-eng-interactive-tutorial sends readers to two other resources. One is "Prompting best practices." The other is Claude Academy, at academy.claude.com. Both pointers sit in the opening notice, which also says that the tutorial was written for retired models.